**My policy mod test checks for `runner: refused by acme-guard`. After updating Claude Code it fails. Isn't "refused" the message?**

It was on older versions. When a policy mod stops another mod in a `claude plugin test` run, the thrown error's wording depends on your Claude Code version. On v2.1.326 or later it says "hooks module left out", as in `runner: hooks module left out by acme-guard`. Versions before v2.1.326 say "refused". In that example, `runner` is the mod that was stopped and `acme-guard` is the policy mod that stopped it.

To make the test pass on either side of that version, match the caught `error.message` with a regex that accepts both phrasings:

```typescript
expect(message).toMatch(/^runner: (hooks module left out|refused) by acme-guard/)
```